Every Friday, a brand lead at a design agency fixes colleagues' slides by hand: wrong tone here, wrong look there. He also notices that people keep solving the same small problems separately.

Blank Metal, an AI-native engineering firm of 30, handles both issues with Claude skills, which package a solution for reuse. Chief Revenue Officer Elli Rader told Anthropic that the firm built a set of internal skills to eliminate friction points, and that anything which can be packaged into a reusable skill gets shared across the organization, "so the whole team gets faster every time someone solves a problem once."

The firm's brand voice and visual guidelines are embedded through skills as well. As a result, Rader said, the decks, docs and deliverables that come out of Claude Cowork align automatically instead of having the guidelines applied individually. For client presentations, the team also builds artifacts, dashboards and HTML-based visualizations.